**What `runner.RunToCompletion` returns**

`runner.RunToCompletion(context.Background())` keeps the conversation loop of the Anthropic Go SDK's beta tool runner going until Claude gives a final response. Its results are a `*BetaMessage` and an error. The message's `Content` field is a `[]BetaContentBlockUnion`, a slice of content blocks that a type switch can narrow. The method is meant for simple one-shot usage; `runner` comes from `client.Beta.Messages.NewToolRunner`.

```go
message, err := runner.RunToCompletion(context.Background())
if err != nil {
    log.Fatal(err)
}
```